One Workload Identity Federation (WIF) list in the Claude Admin API arrives whole: the workspaces of a federation rule, which are not paginated. The lists of service accounts, issuers and rules come in pages of 20 unless the caller asks for another size from 1 to 100. A client making raw HTTP requests continues by copying the cursor from each response into the next request. The size parameter is `limit`, the response field is `next_page`, and the query parameter that receives it is `page`.